**Taking over by hand when an agent run is already underway**

*Our backend creates Claude Managed Agents sessions. Now and then one goes in an odd direction and I'd like to hop in, see what it's doing and correct it. Is there tooling for that?*

Yes. The `ant` CLI has a command for it, starting with version 1.32.0:

```bash
ant beta:sessions connect sesn_011CZkZAtmR3yMPDzynEDxu7
```

Replace the ID with your session's ID. The command attaches to a session that already exists, such as one your backend created. It loads the transcript so far and then keeps following it live while the agent works. From there you can step in: send the agent a message, interrupt it, or allow or deny a tool call that is waiting for approval. On a CLI older than 1.32.0, update first.